Nobody configured the new #trail-maps channel at a ski resort operator, yet Claude answers there in the same style as everywhere else. The developer who looks after Slack wonders whether he has to write values onto the channel to keep it that way.

He doesn't. Claude Tag settings, which govern whether Claude is on in Slack and how it behaves, are inherited by default. A channel takes them from its workspace and from the organization's Slack defaults, which an organization owner sets in claude.ai. That inheritance explains the behavior he sees.

When a channel should follow those values, the right move is to leave the setting alone. He should send a value through the Claude Tag API only where #trail-maps needs to differ. That API is a beta, available to Claude Enterprise organizations only, and it requires an Enterprise Admin API key.